**Hey, we're about to benchmark Claude on support ticket triage. Can I just run the example evaluation from Anthropic's guide and see what comes out, or is there prep?**

There is prep. The evaluation needs test cases to run on, and Anthropic's ticket routing guide assumes you have developed them beforehand. Each case supplies a ticket along with its actual intent, the category it should receive, so that Claude's prediction has something to be compared against.

With those ready, the example measures two key metrics. Accuracy comes from comparing the predicted intent with the actual one, and cost per classification is calculated from the token usage of each Claude API call. Those two are the example's choice, and you might need to assess Claude on other axes depending on which factors matter to your application.